Five times more changes to a production environment produce five times more incidents, on the condition that the change failure rate stays at the same level. The reasoning behind this warning is that when AI agents speed up the development phase, the limiting factor moves downstream, toward production. The warning came from Delivery Hero's Vice President of Platform, Rodrigue Schäfer, whose organization built the Herogen autonomous software delivery agent.